**Our in-cluster gateway listens on plain HTTP and mimics Bedrock InvokeModel. Is an `http://` address fine for `bedrock-invoke`?**

No, the URL must be `https://`. With `format: bedrock-invoke`, a self-hosted Claude Managed Agents server treats `inference.gateway.url` as the gateway's model route. The address must also end in `/invoke`, and `{model}` marks where the model ID goes.

```yaml
inference:
  provider: gateway
  gateway:
    url: "https://llm-gateway.example.com/v1/model/{model}/invoke"
    format: bedrock-invoke
    model_map:
      claude-sonnet-5: "us.anthropic.claude-sonnet-5"
```

You'll need an HTTPS address for the gateway before this format can be used. Alongside this block, `inference.credentials` supplies the gateway's key, and `model_map` needs an entry for every model that your agents can name.